An automated pipeline at a company that sells bicycle parts is supposed to record what a catalog-writing agent does and pass it a follow-up instruction. The developer's first draft reuses the command he runs by hand to watch the agent, with keystrokes piped in.

That command, `ant beta:sessions connect` (`ant` CLI 1.32.0 or later), is the wrong tool for unattended work. Unless it is given `--web`, which opens the viewer in a browser, it needs an interactive terminal with a person at the keyboard.

Scripts that work with a Claude Managed Agents session use two other `ant` commands. `ant beta:sessions:events stream` covers reading the session's events, and `ant beta:sessions:events send` covers sending events to it. The developer builds the pipeline on that pair and keeps `ant beta:sessions connect` for the times he wants to watch and steer a session himself.